Claude Code runs that are hosted in the cloud and start on a schedule or a trigger are called cloud scheduled tasks (earlier, routines). Managing them, including through `/schedule`, depends on one tool, `RemoteTrigger`, whose input the TypeScript Agent SDK types. If a session lacks the tool, check three things: whether it is signed in with a claude.ai account on a plan that enables cloud scheduled tasks, whether the organization has its `allow_remote_sessions` policy switched off, and, from Claude Code v2.1.227 onward, whether an Owner disabled scheduled tasks for the organization.